Two separate request fields have to be filled before Claude can use an Agent Skill from Go. One declares a code execution tool, which every skill needs, and that declaration goes in `Tools`. The other carries the skills themselves, and it is not the tool list. The Anthropic Go SDK takes them in `Container`, written as `anthropic.MessageCreateParamsContainerUnion{OfContainers: &anthropic.ContainerParams{Skills: skills}}`.

```go
params := anthropic.MessageNewParams{
    Model:     "claude-opus-5-6",
    MaxTokens: 16000,
    Tools: []anthropic.ToolUnionParam{
        {OfCodeExecutionTool20260521: &anthropic.CodeExecutionTool20260521Param{}},
    },
    Container: anthropic.MessageCreateParamsContainerUnion{
        OfContainers: &anthropic.ContainerParams{Skills: skills},
    },
    Messages: messages,
}
```